**Q: Engineers keep hitting their Claude Enterprise spend cap mid-month and finding out the hard way. How can I spot them before they're blocked?**

Begin with spend and then check caps. The cost endpoint of the Usage and Cost Analytics API gives you month-to-date spend per member. Take the top spenders, or everyone above a dollar threshold, and fetch only their caps in batches from the Spend Limits API with `GET /v1/organizations/spend_limits/effective`. Compare `period_to_date_spend` with `amount` to flag those who are close.

You then have three ways to respond to a flagged member:

1. Raise the cap with `POST /v1/organizations/spend_limits`.
2. Approve the member's pending increase request, if one exists.
3. Contact the member directly.

The first two need the `write:spend_limits` scope.